Nikhil, a security analyst, is writing an alert that fires whenever someone changes his company's organization-wide rule on Claude phone apps. On Enterprise plans, changes to the organization-level Mobile app restriction setting are recorded in two places. Audit logs use these events:

```
org_public_mobile_apps_enabled
org_public_mobile_apps_disabled
org_managed_mobile_apps_enabled
org_managed_mobile_apps_disabled
```

In the Compliance API, the change is recorded as `claude_organization_settings_updated`.

His manager also asks for a count of employees who tried to open a blocked app. Nikhil can't build that report from either place, because individual blocked attempts aren't logged. Restrictions placed on custom roles produce separate role permission events, which his alert would need to watch as well.